**Update Workspace on Claude Platform on AWS**

Update Workspace, a beta endpoint, is reached on Claude Platform on AWS through the regional host `aws-external-anthropic.$AWS_REGION.api.aws`. The curl request is signed with SigV4 by way of the `--aws-sigv4` and `--user` options. The example also sends four headers: `x-amz-security-token`, `anthropic-workspace-id`, `anthropic-version` and `Content-Type`.

```bash
curl https://aws-external-anthropic.$AWS_REGION.api.aws/v1/organizations/workspaces/$WORKSPACE_ID \
    -H 'Content-Type: application/json' \
    -H 'anthropic-version: 2026-10-21' \
    --aws-sigv4 "aws:amz:$AWS_REGION:aws-external-anthropic" \
    --user "$AWS_ACCESS_KEY_ID:$AWS_SECRET_ACCESS_KEY" \
    -H "x-amz-security-token: $AWS_SESSION_TOKEN" \
    -H "anthropic-workspace-id: $ANTHROPIC_AWS_WORKSPACE_ID" \
    -d '{"name": "Workspace Name"}'
```